Two questions about a Claude Code mod became easier to answer on November 30, 2026: which names it spells out when registering commands, tools and agents, and whether it might capture Enter in the prompt box. Version 2.1.333 started reporting the names written at `$.command.register`, `$.tool.register` and `$.agent.register` calls, and the mods whose `ui.key` hook may take Enter. Both reports come from running `claude plugin validate`.